**Q: So we bought a new lathe a few weeks after confirming our floor layout in Claude for Manufacturing, and it's in the exports now. Where does it turn up in the daily report?**

It appears in a list under the floor schematic. The `daily-production-report` skill drops nothing silently. An asset in the data with no machine on the plan is listed with its figures under "Not on the floor plan". The reverse case, a drawn machine with no asset, goes under "On the plan, not in the data".

An asset like your lathe, which appeared in the data after the layout was confirmed and is on neither list, goes under "Not on the floor plan" with the note "new since the layout was confirmed". The skill does not place it on the map.